No call edits an existing version of a Claude Managed Agents agent in place, since the agent object is immutable per version. A real change, such as a system prompt that now demands tests, results in a new version instead. Ruby code learns that version by reading the `version` field of the object it gets back. The method that makes the change and returns that object is `client.beta.agents.update`.

```ruby
revised = client.beta.agents.update(
  agent.id,
  version: agent.version,
  system_: "You are a helpful coding agent. Always write tests."
)
puts revised.version
```